**Where do I switch on compaction for a Managed Agents session? I already use the `compact_20260112` edit in the Messages API.**

There's nothing to switch on. In Managed Agents on Claude Platform, compaction is always on, and it compacts the session's conversation history so that it fits the context window. The opt-in you're used to belongs to the Messages API, where threshold compaction (beta) must be requested by adding the `compact_20260112` edit to `context_management.edits` and begins at 150,000 input tokens by default. Usage differs between the two products: Messages API requests need the edit, while Managed Agents sessions are compacted without any opt-in from you.